**Copy the error, don't summarize it**

Marcus, a data engineer at a retail chain, asked Claude for a sales report and got a failure back. His draft to Anthropic says only "auth error."

The connection came from Claude Tag's **Federated agent access**, which connects Claude to a gateway, AWS role, Google Cloud identity, or authorization server. If no troubleshooting entry resolves the problem, Marcus contacts his Anthropic account team and includes the error text Claude reported. That text should include the HTTP status and, where the error shows one, the connection's name.

In his thread, Claude reported `injection failed` with HTTP 502, so that wording goes in the message. The connection name, together with the time of the request, is enough for Anthropic to find the entry in its logs. Marcus never sends the token itself.